A user-impact-ranked report on the past 24 hours of Sentry issues, with Seer root-cause analysis where available, can be produced on a cron schedule with no host process. A Claude Managed Agents deployment launches each session, and the agent reads issues over Sentry's hosted MCP server. No token reaches the sandbox: setup in Claude Code with Sentry's Agent Plugin stores a browser OAuth grant in a vault as an `mcp_oauth` credential, and Anthropic refreshes it and injects it on the MCP connection. This triage agent is the `sentry/` quickstart.